**`AWS_BEARER_TOKEN_BEDROCK` in Claude Code**

`AWS_BEARER_TOKEN_BEDROCK` is the environment variable that holds an Amazon Bedrock API key. Such a key is a bearer token, valid only for Amazon Bedrock, that authenticates requests in place of AWS credentials. Whenever the variable is set, Claude Code authenticates with the key it contains. In Bash or Zsh:

```bash
export AWS_BEARER_TOKEN_BEDROCK=your-bedrock-api-key
```